**Q: Added `allowed_callers` and a working request broke**

We've named `query_database` in `tool_choice` for a long time. After setting its `allowed_callers` to only the code execution version, every request returns HTTP 400. What changed?

**A:** The tool lost its `"direct"` caller. On the Claude API, `allowed_callers` lists who may invoke a tool, and a code execution version there (`code_execution_20260120` or later) enables programmatic tool calling, meaning calls from Claude's container code. When `tool_choice` names a tool whose list omits `"direct"`, the API answers with a 400 `invalid_request_error`.

You have two fixes. One is to add `"direct"`:

```json
"allowed_callers": ["direct", "code_execution_20260120"]
```

The other is to take the tool out of `tool_choice` and let Claude call it from code. Note that `tool_choice` can't force a programmatic call of a specific tool.